**Why Claude still has context after a Slack task ends**

Finishing a task in Slack does not wipe what Claude learned in the channel or workspace. The context is kept because Claude relies on it to do its work. Two safeguards apply: what Claude remembers and does stays within channel boundaries, and admins are able to review it or delete it. This retained context is the memory of Claude Tag, Claude's Slack integration, which Team and Enterprise plans can use in beta.